**Prebuilt workers and the Google Cloud exception**

Prebuilt environment workers ship in four places: the `ant` CLI and the Python, TypeScript and Go SDKs. An environment worker is the process that claims sessions from a Claude Managed Agents self-hosted environment (beta) and runs their tool calls on your infrastructure. Sandbox providers, among them Cloudflare, Daytona and Modal, publish platform guides of their own. Claude Models on Google Cloud (Anthropic managed) is different: there you write the worker yourself, and it calls the Environments Work endpoints.